To see which tool in a published connector is producing errors, a publisher can read the per-tool error breakdowns that Anthropic supplies for connectors in the Claude connector directory. These breakdowns appear together with a health score, error rates and latency figures. All of them belong to the Health section of Claude's connector dashboard, a public beta feature described in the Claude changelog on June 8, 2026.